The tax-season-organizer skill in Anthropic's small-business plugin addresses the corporation exemption in its gotchas file. According to that file, corporations are generally exempt from 1099-NEC requirements, but S-corps and some professional corporations are exceptions. The skill accordingly tells Claude not to exclude a vendor from the 1099 list automatically because "Inc." appears in its name, and to flag the vendor for the accountant with a note.